Frontend Design is a plugin in the Claude marketplace, found at claude.com/marketplace/plugins/frontend-design. Its listing summarizes it in one line as a "Frontend design skill for UI/UX implementation", meaning a skill aimed at building user interfaces and user experiences. The install counter on that listing showed 1,134,112 installs. The page also offers a link to view the plugin's source.